Full environment access is what any script shipped inside an Agent Skill gets when it runs. For that reason, an enterprise reviewer who opens a Skill directory and finds a Python, shell or JavaScript file (`*.py`, `*.sh` or `*.js`) has found something to weigh heavily before approving deployment. In the risk tier assessment for Skills, this finding belongs to the code execution indicator, which carries a High concern level.